"Show me only the Claude add-ons that staff made for themselves in August," says the head of IT at a publishing house. The developer's script currently downloads everything and discards most rows.

The Plugins API, available to Claude Enterprise organizations only, can narrow the list itself. `GET /v1/organizations/plugins` (scope `read:plugins`) accepts these filters:

- `owner_type`: `organization` or `user`
- `owner_user_id`: an ID prefixed `user_`, which still finds a member's plugins after that member leaves the organization
- `marketplace_id`
- `created_at[gte]`, `created_at[gt]`, `created_at[lte]` and `created_at[lt]`, each an RFC 3339 timestamp

Filters combine with AND, so `owner_type` set to `user` plus a `created_at[gte]` and `created_at[lt]` pair gives the August list. One trap remains: an `owner_user_id` or `marketplace_id` that matches nothing in the organization produces an empty page instead of an error, so a mistyped ID looks like "no plugins".